An agent that needs to send and receive email can be given an address of its own, so that its mail stays apart from the user's personal mailbox. The Claude marketplace lists a plugin for this purpose, called AgentMail. Besides sending and receiving, the listing names three more abilities: creating inboxes, automating email workflows, and creating accounts with AgentID.